Maren, who runs IT for a freight brokerage, has just let Claude act without constant approval prompts, and a colleague asks her who actually vets each action. She assumed a single checker handled everything.

In Claude Desktop on 3P, Auto mode has a safety classifier review Claude's actions and block the ones it judges risky. The review has an order. A session first asks the organization's model provider for a review. The exception is a gateway where server-side Auto mode checks are off, because sessions there don't ask the provider first. Whenever the provider doesn't review the session, Claude Code's built-in safety check does the review instead. The built-in check ends for all organizations, and after that Claude Desktop 19.9903.1 or later asks the provider even where server-side checks are off.